A lab manager is asked to order a set of computer-designed binders and wants to know what a person must verify first.

The Binder Gauntlet guide, in Anthropic's anthropics/life-sciences repository, lists five hand checks before anyone orders or expresses a design, or shows it outside the team:

1. Open several design models next to the target structure, and confirm the binder sits on the claimed site with a plausible interface.
2. Search every sequence against public databases and your own collections for close matches to known proteins and existing binders of this target.
3. Read the developability table in the validation dossier (`dossier.md`) against your expression system's rules.
4. Read the dossier's "not checked" list against your own diligence list.
5. Confirm the team applied the verdict of the held-out predictor, the prediction program kept out of the design session.